# Worked Example: From a List of Type Names to `using` Lines in C#

A developer has sketched a program against the Anthropic C# SDK for the Claude API and jotted down what it references:

- `AnthropicClient`
- `UserMessageParam`, `TextBlock`, `ToolUseBlock`
- types for the Batch API
- `BetaToolRunner`
- `AnthropicRateLimitException`

Each entry maps to one namespace.

`AnthropicClient` is found at the root, in the plain `Anthropic` namespace, which also carries the top-level options.

`UserMessageParam`, `TextBlock` and `ToolUseBlock` are non-beta request and response types, so they come from `Anthropic.Models.Messages`. The same import covers `MessageCreateParams`, `Model`, `AssistantMessageParam`, `ContentBlock`, `ToolResultBlockParam`, `Speed` and the `Tool*` classes that define tools.

The Batch API types have a namespace of their own, nested beneath the messages one: `Anthropic.Models.Messages.Batches`.

`BetaToolRunner` is a beta helper that drives a tool execution loop automatically. Helpers of this kind are not kept under `Models`; the runner and the other beta helper utilities belong to `Anthropic.Helpers.Beta`.

`AnthropicRateLimitException` is an exception type, and those are collected in `Anthropic.Exceptions` next to `AnthropicApiException` and `Anthropic5xxException`.

The five answers produce the following import block:

```csharp
using Anthropic;                          // AnthropicClient, top-level options
using Anthropic.Models.Messages;          // UserMessageParam, TextBlock, ToolUseBlock
using Anthropic.Models.Messages.Batches;  // Batch API types
using Anthropic.Helpers.Beta;             // BetaToolRunner (beta)
using Anthropic.Exceptions;               // AnthropicRateLimitException
```

In a real project, each file imports only the lines for the types that it names.